**Where's the form to register my own Claude Code plugin marketplace? I assumed that someone has to approve it before people can use it.**

No such form exists for a marketplace that you run yourself. Your marketplace is a single file, `.claude-plugin/marketplace.json`, that lists your plugin. Add it to a git repository, and the plugin counts as published as soon as the file is there.

You choose where the file lives: it can sit in the same repository as the plugin, or in a separate repository. You may be thinking of Anthropic's directory, which is a different route and does take submissions, through the developer portal at claude.ai/directory/manage.